Several tutoring-free bookshops are waiting to pay for their own Claude usage in a shelf-talker and staff-pick writer, and the developer needs an order of steps for opening it up.

For Linked billing, which is prerelease beta software under Claude Platform OAuth and might not be suitable for production use, the sequence starts with a test customer: a second Claude organization belonging to the developer. Until the OAuth app is live, only people on its **Test users** list can link it. The developer confirms in the Claude Console that the test customer is linked, sends a request billed to it (which costs that organization real money), and checks the bill in the Console. Once the test works, publishing the app lets bookshops link it.

Before they do, the product should tell them that they're billed only for Claude usage that they and their users cause in it.